**Q: I'm about to try iOS testing in Claude Code Desktop for the first time. Can Claude just start driving a simulator, or do I get a say?**

A: You get a say. The first time Claude uses a given simulator, the desktop app asks you to allow it, and that consent covers controlling that device and taking screenshots of it. The exception is Bypass permissions mode, where the app might not ask. To take away Claude's simulator tools altogether, turn off simulator access in the desktop app's settings.

The iOS Simulator pane is in public beta on macOS. Pro, Max, Ultra, Team, and Enterprise plans include it, except Enterprise organizations with a HIPAA configuration enabled, and third-party providers don't.